**I heard OffDeal needed a sizable banking staff to get its first deals done. True?**

No. According to Anthropic's OffDeal case study, the AI-native investment bank closed eight deals in its first year with a team of two bankers. Those eight deals totaled $91M in transaction value. The case study sets that result against a market where a single deal typically takes 9 to 12 months. OffDeal offers M&A advisory to businesses making $1 to $20 million in annual profit, and it uses Archie, an agent built on the Claude Agent SDK, for work across the deal lifecycle.